`cursor` is the variable that tracks position in a scheduled read of Security posture activities from the Compliance API Activity Feed. It is null at the start, so the first request carries only the query. After each page, unseen activities are stored, the loop ends if `has_more` is false, and otherwise `cursor` takes `last_id`:

```text
cursor = null
loop:
  if cursor is null:
    page = GET /v1/compliance/activities?{query}
  else:
    page = GET /v1/compliance/activities?{query}&after_id={cursor}
  for activity in page.data:
    if activity.id is not in stored_ids:
      store(activity)
      add activity.id to stored_ids
  if not page.has_more: break
  cursor = page.last_id
```

When the query includes `order=asc`, `after_id` returns the next page of newer activities.